A nonprofit director has a board meeting on Friday and three messy files: an overlong report, a spreadsheet with broken formulas, and crowded slides.

Claude for Google Workspace handles all three. It is a Claude sidebar extension in beta for Pro, Max, Ultra, Team, and Enterprise plans.

In Google Docs, Claude drafts, rewrites, shortens, and restructures long documents: "This brief is 14 pages. Cut it to 6 without losing any of the numbered requirements."

In Google Sheets, it builds models, explains, writes and fixes formulas, cleans up data, and adds charts: "Find why the VLOOKUP in the Summary tab returns #N/A for some rows and fix it."

In Google Slides, it creates, splits, tightens, and restyles slides: "Slide 7 is a wall of text. Split it into two slides and keep the deck's styling."